A developer building a desktop tutoring app in C++ notices that his sound-related event handlers sometimes seem not to fire right after a student enters a room. He copied his join code from a sample that turns audio on as part of joining.

The Zoom plugin in Anthropic's knowledge-work-plugins repository includes a "UI Integration Guide for Zoom Video SDK Windows", and its production quality review flags this setting. In both the Win32 sample and the C++/CLI wrapper (the layer that lets C# apps use the native SDK), `sessionContext.audioOption.connect = true` during join is rated a medium-severity issue, because it may miss audio callbacks. The guide recommends joining with audio disconnected and calling `startAudio()` in the `onSessionJoin` callback.

```cpp
// BEFORE (current - problematic)
sessionContext.audioOption.connect = true;  // May miss audio callbacks

// AFTER (recommended)
sessionContext.audioOption.connect = false;
```